**Ready-made shell and file tools for Node in the Anthropic TypeScript SDK**

An agent that runs on your own host often needs a shell plus tools for reading, writing, editing and searching files. The Anthropic TypeScript SDK ships implementations of `bash`, `read`, `write`, `edit`, `glob` and `grep`, which together form the standard `agent_toolset_20260401` set. Because their operations act directly on the host machine, place them in a container or similar isolation boundary under your control. They come as `BetaRunnableTool` objects, which `client.beta.messages.toolRunner` also takes. The beta function that returns them is `betaAgentToolset20260401(ctx)`, imported from `@anthropic-ai/sdk/tools/agent-toolset/node`, a module that works only on Node.